"Whose idea of an acceptable deal is this tool measuring against, ours or its own?" asks a general counsel at a logistics firm before letting her team run supplier contracts through Claude. In the vendor-ai-review skill of the ai-governance-legal plugin, in Anthropic's claude-for-legal repository, the yardstick is hers. For each core AI term, the skill tells Claude to extract what the vendor's contract actually says and compare it with the team's position. Those positions live in the `## Vendor AI governance` section of this file:

```
~/.claude/plugins/config/claude-for-legal/ai-governance-legal/CLAUDE.md
```

Each position has three levels: the standard, the acceptable fallback and the automatic no. The default positions come from this playbook, not from the skill itself. The purpose of the review is to check what the company agreed to against what it wants, and to flag the gaps between the two.